**Argument validation in plugin-dev's command-development skill**

Argument validation is a pattern in the plugin-dev plugin's command-development skill that checks a Claude Code slash command's argument with inline bash, written as `!` followed by a command in backticks:

```markdown
---
description: Deploy with validation
argument-hint: [environment]
---

Validate environment: !`echo "$1" | grep -E "^(dev|staging|prod)$" || echo "INVALID"`

If $1 is valid environment:
Deploy to $1
Otherwise:
Explain valid environments: dev, staging, prod
Show usage: /deploy [environment]
```

The deploy goes ahead when the first argument, `$1`, is valid. Otherwise Claude explains the accepted environments and shows the usage.